The active profile on disk, named in the `active_config` file or else `default`, now comes last when a Python v2 or TypeScript v1 Claude API client looks for a credential that code did not pass. The workload identity federation variables are checked ahead of it. TypeScript v0 had these two reversed. Python v1 reversed them only when `ANTHROPIC_CONFIG_DIR` was set or an `active_config` file existed. In Python, setting `ANTHROPIC_PROFILE` keeps that profile in use.